When deciding where a piece of information goes in CLAUDE.md, the project context file for Claude Code, the content points to a heading. Build, test, dev and lint belong under Commands. Directory structure belongs under Architecture. Entry points and config go under Key Files, and project conventions go under Code Style. These are four of eight sections, each to be used only where relevant, recommended by the claude-md-improver skill in the CLAUDE.md Management plugin of Anthropic's claude-plugins-official repository.